**Decision guide: does the Wealthbox connector for Claude fit a firm?**

The Wealthbox connector, listed in the Claude marketplace, brings data from the Wealthbox CRM (customer relationship management system) into Claude. Four questions help a firm compare its needs with what the listing offers.

**Does the firm already use Wealthbox?** The connector is built for financial advisors, enterprise RIA (registered investment adviser) firms and broker-dealers that already run client relationships in Wealthbox.

**Is the daily work covered?** From inside Claude, users can search contacts and update them, read existing notes and add new ones, and follow opportunities across the pipeline. Projects and workflow templates can be managed, tasks can be looked up or created, and calendar events and meetings tied to any client can be checked.

**Has the firm customized its CRM?** The connector handles the custom objects and custom fields specific to a firm. It can also organize records with comments and tags, link related contacts to each other, and look up users, teams and workspaces across the organization.

**Does the firm want Claude to add records as well as read them?** The listed tools for creating and adding include:

- Contacts: CreateContact and AddRelatedContact
- Notes, comments and tags: CreateNote, CreateComment, CreateTag and AddTag
- Pipeline and calendar: CreateOpportunity and CreateEvent
- Work management: CreateProject, CreateTask and CreateWorkflow
- Firm-specific records: CreateCustomObject